Owen, an organization owner at a parks authority, needs two snapshots of Claude for Government activity: the past day, after a rollout to a new team, and the past quarter for a board packet.

The Analytics page handles both with a time window. Everything below the **Usage** divider is scoped to the window he chooses, from **24 hours** to **90 days**. The figures there are requests, input tokens, and output tokens, plus estimated spend when he is in the **Self-managed tiers** view. The **Anthropic-managed tiers** view does not show spend. Owen selects **24 hours** for the rollout check and **90 days** for the board. The **Active users** section is separate and uses fixed daily, weekly, and monthly periods. For days more than 90 days back, he would use the **Breakdown** tab, which is in beta.